As month end approaches, a fund controller is juggling preparation for closing the books, reconciling figures and confirming that fees were charged correctly. She wants help but does not want to give up control of how holdings are valued. Anthropic's guide "The AI investment firm" addresses her role in the back-office fund finance and treasury seat. Claude takes on close prep, shadow NAV tie-outs and fee checks. Valuation calls and the administrator stay with the team. Anthropic's operating model in the guide assigns routine work to Claude and keeps decisions with people, so the controller hands Claude the close preparation, tie-outs and fee checks, and her team continues to make valuation calls and deal with the administrator.